Priya keeps a small shell script that summarizes open pull requests and bugs using `gh pr` and `gh issue`. When Claude runs it in a Claude Code cloud session, each command returns a 403 that begins `GitHub GraphQL is not available from Claude Code sessions`.

In Anthropic-hosted environments, GitHub traffic passes through the GitHub proxy, and that proxy rejects requests to GitHub's GraphQL endpoint. Subcommands of the `gh` CLI that use GraphQL, including `gh pr` and `gh issue`, hit the same 403 as a direct GraphQL call.

The error message names the fallback, which is GitHub's REST API called through `gh api`:

```bash
gh api repos/{owner}/{repo}/...
```

Priya rewrites the script's calls in that form, filling in the owner, the name of a repository attached to the session, and the REST path she needs.